**Why can't I pick the Enterprise Frontier Safeguards card on my existing workspace?**

*We've been on Legacy Zero Data Retention for a long time. I assumed I could flip our current workspace over to Enterprise Frontier Safeguards, but the Claude Console won't let me choose the card. We're on Claude Models on Google Cloud (Anthropic managed). Bug?*

It's the expected behavior. The Claude Console doesn't let you select the **Enterprise Frontier Safeguards** card for a workspace that already exists on **Legacy ZDR** (Legacy Zero Data Retention). An organization with that arrangement has to create a fresh workspace for Enterprise Frontier Safeguards (EFS), a beta feature, and choose the card during creation. If your company also holds a Business Associate Agreement (BAA) with Anthropic in addition to Legacy ZDR, the requirement goes further: EFS belongs in a new organization.